Every few minutes, a background loop in a subtitle translation service on ECS asks AWS for a fresh identity token and rebuilds its Claude client so that long jobs keep running. The loop is home-made and fragile.

The Anthropic SDK can do this work as part of Workload Identity Federation (WIF), the mechanism by which an AWS workload authenticates to the Claude API by exchanging an AWS-signed OIDC identity token. On the AWS STS path, the workload calls STS `GetWebIdentityToken` with `https://api.anthropic.com` as the audience and passes the result to the SDK's federation credentials. In Python the option is `identity_token_provider`.

Where that option takes a token provider, the SDK calls STS again on each refresh. The team can hand over the function that fetches the token and delete the loop. The same integration covers Lambda, EC2, ECS and EKS, because it uses the workload's ambient AWS credentials.